**The personal setup that didn't come along**

Marek, a freelance data engineer, has tuned Claude Code on his laptop with personal preferences and a few reusable workflows stored in his home folder. He starts a task in the cloud before a train ride, and Claude behaves as if none of that customization exists.

This follows from where each kind of session runs. Claude Code sessions on your machine read your local CLAUDE.md (project instructions), settings, and skills (`SKILL.md` files holding instructions or workflows). A cloud session runs in a cloud sandbox and starts from a fresh clone of your repository. It doesn't read `~/.claude/` on your machine, so Marek's user settings at `~/.claude/settings.json` never reached it.

For work that depends on that home-folder setup, he should run the session locally. Remote Control lets him continue such a local session from his phone or browser.